**The 1,048,576-byte message limit in the Claude Agent SDK for Python**

Unless it is configured otherwise, an agent built with the Claude Agent SDK for Python has a message buffer of 1,048,576 bytes, or 1MB. An agent that handles images or other large data may produce a message bigger than this, and the result is a buffer overflow error in the message reader. The 1MB figure is the default value of `max_buffer_size`, a setting on `ClaudeAgentOptions` that can be raised when the agent's work calls for more room.